**Q:** I got Claude Code as far as the **Cloud gateway** screen, so I assumed my Claude for Government setup was done. But it says `Gateway login is required by your organization's policy`. What did I miss?

**A:** The gateway address is likely absent: `forceLoginGatewayUrl` is missing or empty in your managed settings, the system-level configuration that directs users to your agency's sign-in. Add the Claude for Government gateway address to the same managed settings that hold `forceLoginMethod`:

```json
"forceLoginMethod": "gateway",
"forceLoginGatewayUrl": "https://<claude-for-government-host>/gateway-api"
```

Substitute your own gateway address for the placeholder, then restart Claude Code. On a correctly configured device, the **Cloud gateway** screen shows that address and the user presses **Enter** to connect. Claude Code in Claude for Government is in early access.